# How to send a first message with `AnthropicGoogleCloud` in Python

These steps call Claude Haiku (`claude-haiku-5-5`) through Google Cloud with the Anthropic Python SDK, using Application Default Credentials (ADC), the recommended way to authenticate this client.

**1. Install the SDK with Google auth support.** That support is an optional dependency, so name the extra:

```bash
pip install "anthropic[google_cloud]"
```

**2. Sign in to Google Cloud.**

```bash
gcloud auth application-default login
```

**3. Create the client and send a request.**

```python
from anthropic import AnthropicGoogleCloud

client = AnthropicGoogleCloud(
    project="your-gcp-project",
    location="us-central1",
    workspace_id="wrkspc_...",
)

message = client.messages.create(
    model="claude-haiku-5-5",
    max_tokens=1024,
    messages=[{"role": "user", "content": "Hello!"}],
)
for block in message.content:
    if block.type == "text":
        print(block.text)
```

No credential appears in the constructor. The client finds ADC by calling `google.auth.default()`. It does so lazily, when the first request goes out, and then caches the result for the life of the client. The `gcloud` login is one of several sources that ADC covers. The others are `GOOGLE_APPLICATION_CREDENTIALS`, workload identity on GKE or Cloud Run, and the metadata server on GCE or Cloud Functions.

In this example the client derives its own URL, which makes `workspace_id` necessary for the Messages call. The value looks like `wrkspc_...` and can come from `ANTHROPIC_GOOGLE_CLOUD_WORKSPACE_ID` instead of the argument. Only routes under `/v1/organizations`, `/v1/user_profiles` and `/v1/compliance` work without one, because the client sends those to the project's organization endpoint.